Acting versus stopping is settled in two sentences of the autonomy block, the system prompt addition that helps Claude Fable 5.1 finish unattended work on the Claude API:

```text
For reversible actions that follow from the original request, proceed without asking. Stop only for destructive actions or genuine scope changes the user must decide.
```

An exception follows. When the user is describing a problem, asking a question, or thinking out loud rather than requesting a change, the deliverable is the model's assessment. It is told to report findings, stop, and apply no fix until the user asks for one.